After several upgrades, the cluster behind a hotel chain's housekeeping-roster agent still shows objects labelled `cma-onprem`. A developer suspects that the upgrades never took effect, because every current instruction says `cma-server`.

The old label is not evidence of a failed upgrade. Self-hosted Claude Managed Agents releases 0.15.0 and earlier use the name `cma-onprem` where later releases use `cma-server`. For a Kubernetes deployment first installed on one of those releases, `earlierNames: true` in the server values file keeps the objects under their earlier names through every upgrade. The hotel chain installed at 0.15.0 and has that setting.

The practical consequence is that documented commands need adjusting. Whenever a command names one of the affected objects, the developer substitutes the cluster's own name, for example `cma-onprem` for the server's Deployment and Service. The `cma-server` namespace and the `cma-server-image` image are unaffected by the setting.